**Wiring an alert for federated Claude API logins from our kubeadm cluster. What separates a good token exchange from a bad one, and is `expires_in` a timestamp?**

It is a number of seconds. In Workload Identity Federation (WIF), a pod on a self-managed Kubernetes cluster trades its projected service account token for an Anthropic access token. When that trade works, the result has an `access_token` whose value starts with `sk-ant-oat01-`, alongside `expires_in`.

A failed exchange can return HTTP `401` with the error type `authentication_error` and the message `Authentication failed`. That response is opaque, so your alert can report that the exchange was denied but not why. Point whoever gets paged to the authentication history page in the Claude Console for the deny reason.